**`s3_uri` in an `s3_mount` entry**

`s3_uri` identifies the S3 folder in an `s3_mount` skill entry of the beta Create Agent endpoint for Claude Managed Agents on Amazon Bedrock. Its form is `s3://bucket/folder/` with one or more folder names, up to 1024 characters with any `{session_id}` filled in. The bucket must be a general purpose bucket, given by its name and not by an access point alias. A folder name can be the template variable `{session_id}`. Send it as written, and the service substitutes each session's own ID when that session is created.

```json
{"s3_uri": "s3://my-bucket/skills/{session_id}/"}
```